A parser for a pet-sitting marketplace is meant to group records of Anthropic staff views by conversation, yet every record falls into the same "unknown" bucket.

The records are Access Transparency `anthropic_access` activities on the Compliance API Activity Feed, and the `resource_details` object in each one identifies the content that was accessed:

```json
{
  "resource_details": { "type": "message", "id": "msg_1234ABCD" }
}
```

The grouping fails because it relies on `resource_details.parent`. That field identifies the content's parent, for example the conversation ID containing a message, but it is currently `null` or omitted until resources with parents are supported.

The parser should handle two more details. `resource_details.id`, the identifier of the accessed content, is a string or null. `resource_details.type` is an enum whose only current value is `message`; it is extensible for future resource types, so other values shouldn't crash the code.